**Continuing after the model asks for tools in MCP sampling**

One round of tool calls may not finish the job, because a language model's reply to tool results might request further tools. An MCP server therefore typically keeps going: it runs what was asked, appends the results to a fresh `sampling/createMessage` request, reads the next reply, and does this again for as long as necessary. The pattern is called the multi-turn tool loop. It works only with clients that declared the `sampling.tools` capability. Sampling was deprecated in protocol version `2026-07-28`, so new implementations SHOULD NOT build on it.